**Get Bundle Plugins: membership without load status**

Get Bundle Plugins reports everything a Bundle holds in one unpaginated response, and it says nothing about whether each plugin loads. In the Claude Tag API (beta, Claude Enterprise only), the result may contain plugins that stopped loading because they were deleted, withheld by content scanning, or hidden with their marketplace. It may also contain plugins hidden from members after they were added, plus entries stored through claude.ai that aren't plugin IDs. You can send any of these back unchanged in an update.